"What do I have to switch on?" asks a developer whose patent search assistant runs prior-art searches lasting minutes. She wants to acknowledge each search immediately and deliver the findings afterwards, and she expects to need an opt-in header.

The feature is async tools on the Claude Messages API, and it has no beta header of its own. What it does require is the wait tool, declared in `tools` next to the custom tool:

```json
"tools": [
  {
    "name": "search_prior_art",
    "description": "Search patents. A search takes minutes.",
    "input_schema": { "type": "object", "properties": { "query": { "type": "string" } }, "required": ["query"] }
  },
  { "type": "wait_20261101", "name": "wait" }
]
```

Claude (`claude-opus-5-6` in her app) calls `wait` when it has nothing else to do or say until a result arrives, and her application answers that call. Each search is first answered with `status: "running"`.